**Fact-check notes on a draft wiki article about Claude Fable 5.1**

An editor reviewed an internal article on Claude Fable 5.1 (`claude-fable-5-1`), a legacy model released September 1, 2026, and returned three corrections.

*Draft sentence: "Anthropic's system card shows the prompt that the model runs with in the Claude apps."* Two documents have been merged here. The system prompt page reproduces the prompt that Claude Fable 5.1 uses on claude.ai and in the Claude apps. The system card is a report on safety evaluations and deployment decisions. Split the sentence in two, and name claude.ai and the Claude apps whenever the published prompt is described, because those are the places it is documented for.

*Draft sentence: "We could not locate a separate card for Claude Mythos 5.1."* The writer was looking for a second document, but a single card handles both models. The card at https://www.anthropic.com/claude-fable-5-1-mythos-5-1-system-card covers Claude Fable 5.1 and Claude Mythos 5.1 together. Claude Mythos 5.1 has the same capabilities, specifications and pricing as Claude Fable 5.1, and it is offered only to organizations verified through Anthropic's verification programs. Cite the joint card in both models' paragraphs.

*Draft footnote: "Both documents are on platform.claude.com."* Only one of them is. The system prompt belongs to the Claude Platform documentation on platform.claude.com, at https://platform.claude.com/docs/en/release-notes/system-prompts/claude-fable-5-1. The system card is served from www.anthropic.com. The footnote needs two links with two different hostnames.